**What the coordinator agent does**

The coordinator in the Claude Managed Agents (beta) multiagent pattern is the agent that directs a roster of specialist subagents. It chooses the order of steps and what passes from one specialist to the next, and it performs none of the specialist work. In the Claude Cookbook sales-proposal example, the coordinator starts the researcher and the pricing modeler in parallel, runs the case-study picker after the researcher's findings arrive, and then writes the proposal from the reports.